For a landscaping quote tool, a developer keeps a folder of saved HTTP requests that teammates replay by hand. She is adding a request that creates an agent whose shell commands must wait for a person's go-ahead, and she wants the template complete before sharing it.

The feature that fits is permission policies in Claude Managed Agents, which control which tool calls can run; the `always_ask` policy makes each call wait for approval. Permission policies are in beta on every model, so picking a different model does not change what the template needs. Each request carries the beta header `managed-agents-2026-04-01`. Claude Platform uses beta headers to give access to experimental features and new model capabilities before they become part of the standard API, and this is the one that permission policies require.